When naming credential variables for a Zoom Video SDK app, explicit names that begin with `ZOOM_VIDEO_SDK_` are the preferred choice, says the Zoom plugin's Video SDK reference in the anthropics/knowledge-work-plugins repository. A developer may still come across a shorter pair, because some older samples use `ZOOM_SDK_KEY` and `ZOOM_SDK_SECRET`; the advice is to favor the `ZOOM_VIDEO_SDK_*` form over those.